Kenji is writing internal documentation for a data team and wants to record which regions a new workspace uses. The Terraform block that created it says nothing about geography, so he needs to know the defaults.

The `anthropic_beta_workspace` resource in the Anthropic Terraform provider (public beta) has a `data_residency` argument for this. When it is omitted, it defaults to `workspace_geo: "us"`, `allowed_inference_geos: "unrestricted"` and `default_inference_geo: "global"`. `workspace_geo` is the region for workspace data storage, `allowed_inference_geos` lists the permitted inference geos ("unrestricted" allows all of them), and `default_inference_geo` applies when a request omits the parameter.

Those defaults do not come back if the argument is taken out later. Removing `data_residency` from the configuration keeps the current value, so Kenji notes that a block without the argument may still belong to a workspace whose values were set earlier.